**A guard function for zero-token requests (Python)**

A `max_tokens: 0` request on the Claude API runs prefill, writes the prompt cache at the `cache_control` breakpoint and returns no content. Applications use it to pre-warm the cache, and they often build it by copying the parameters of a real request. The copy can bring along fields that the API refuses, so a small check before the call is useful.

```python
def prewarm_conflicts(params: dict) -> list[str]:
    found = []
    if params.get("stream"):
        found.append("stream: true")
    if params.get("thinking", {}).get("type") == "enabled":
        found.append("thinking.type: enabled")
    if "format" in params.get("output_config", {}):
        found.append("output_config.format")
    if params.get("tool_choice", {}).get("type") in ("tool", "any"):
        found.append("forced tool_choice")
    return found
```

Each branch corresponds to a combination that returns `invalid_request_error`.

The first branch catches streaming. Production traffic may stream, but the warm-up call itself has to be non-streaming.

The second catches extended thinking, which is the setting `thinking.type: "enabled"`.

The third looks inside `output_config` and does not reject the whole object. Only `format` conflicts with `max_tokens: 0`. The `effort` key is allowed, as in `output_config={"effort": "high"}`, and it should carry the same value that the real requests send.

The fourth covers forced tool use. A `tool_choice` of `{"type":"tool"}` fails, and so does `{"type":"any"}`.

One rejected case is invisible to this function because it concerns how the request is submitted and not what it contains. A `max_tokens: 0` request placed inside a Message Batches request is also an `invalid_request_error`, so the warm-up needs a code path that calls `client.messages.create` directly. With that case counted, the list of rejected combinations has five entries.